Seeing no activity for an attestation on the Security posture page leaves open whether it changed. The change might predate the point at which recording of these activities started for the organization. It might have happened while Anthropic's Compliance API was off. In rare cases, a change of any kind simply goes unrecorded. For the first two causes, activities are never added afterward, because the Activity Feed does not backfill Security posture events.